**First step before drafting a Claude AI use policy**

*I'm the admin for our nonprofit's Claude account. Do I draft the policy and then circulate it for comments?*

Ask staff first. Before writing anything, run a three-question staff check-in as an anonymous form and give people 3-4 days to answer. On the Claude Team plan, send it to all staff; on Enterprise, send it through team leads.

Leadership and staff usually see AI use differently, and a short check-in closes most of that gap. It also shows what's already happening and gives you raw material, so the policy answers staff's real questions in their own words.